**Q: My decks usually need more than bullet points, things like images, a sound clip now and then, maybe a diagram of a process. What does the Zoho Show plugin for Claude offer on that front?**

The Zoho Show plugin's tool list in the Claude marketplace has five tools named for that kind of content. Two concern media on slides: `createSdkPresentationSlideAudio` and `createSdkPresentationSlidePicture`. Three more carry the word "Structured" and are named for charts, flowcharts and tables: `createSdkPresentationSlideStructuredChart`, `createSdkPresentationSlideStructuredFlowchart` and `createSdkPresentationSlideStructuredTable`. Judging by the names, your images correspond to the Picture tool, your sound clips to the Audio tool, and your process diagram to the Flowchart tool.